If the model should be able to express control flow in its plan, a list of strings is too limited an input. That list is all that the Workflow tool, the fan-out tool in Claude's Python orchestration mode example, accepts. For real workloads, a harness typically lets the model emit a brief program that can branch, loop, and reduce, and then confines its execution to an isolated interpreter. This upgrade goes by the name sandboxed orchestration scripts.